**Tracking user profile changes and enforcement from Ruby**

For updates to a user profile's program status, the Anthropic Ruby SDK has a webhook event, `user_profile.program_status_updated`, which arrived on 2026-11-09 in 2.7.0. Enforcement support came in two earlier steps: enforcement events, together with organization webhook endpoints, shipped on 2026-10-20 in 1.82.0, and enforcement status, actions and a filter shipped on 2026-10-21 in 2.1.0. These all extend User Profiles, the feature that version 1.81.0 made generally available on 2026-10-20.